# How to move Claude Code work between surfaces

Claude Code runs on several surfaces: the terminal, IDE extensions, a desktop app, and the web. Sessions aren't tied to one of them, so you can move work as your context changes. Pick the procedure that matches where you are and where you want to go.

## From your desk to your phone or a browser

Use Remote Control. It lets you step away from your desk and keep working from your phone or any browser.

## From the web or the mobile app to your terminal

1. Start a long-running task in Claude Code on the web or in the Claude mobile app.
2. At your terminal, pull the task in:

```bash
claude --teleport
```

This feature is called Teleport, and it requires a claude.ai subscription.

## From your terminal to the Desktop app

In the current terminal session, run:

```text
/desktop
```

The session continues in the Desktop app, where you can review diffs visually. The command requires a supported platform and sign-in.

## From team chat to a pull request

On Team and Enterprise plans, mention `@Claude` in Slack with a bug report, and you get a pull request back.

## Telling the two commands apart

`claude --teleport` and `/desktop` move work in different directions. Teleport brings a task from the web or mobile app into the terminal, while `/desktop` takes a terminal session out to the Desktop app. A task started on your phone can therefore be pulled into the terminal with Teleport, and that terminal session can then continue in the Desktop app for diff review, provided each command's requirements are met.